**Q: Can a Claude Code teammate find out who else is on its team? I peeked at the team config and one member has no agent type at all.**

Yes, teammates can read the team config, `~/.claude/teams/{team-name}/config.json`, to discover the other members. In experimental agent teams, that file has a `members` array listing each member's name and agent ID.

A missing agent type is normal. The lead's entry always carries the type `team-lead`. A teammate's entry records whichever agent type the lead named when spawning it, either a built-in type or a subagent definition, and the field is omitted when the lead named none. Leave the gap as it is: Claude Code generates this file and stores runtime state in it, so you shouldn't edit it.